`agent_proxy_hook_missing` is a log line that Claude Code's self-hosted Agent Proxy writes when the hooks folder or the `request` file doesn't exist, in which case the proxy starts without a request hook. After you restart the proxy with a hook, read its log from that start through the `agent_proxy_listening` line and check that `agent_proxy_hook_missing` doesn't appear.